**Why does the Anthropic Go module have both `vertex` and `googlecloud`? Is one an old name for the other?**

They aren't aliases. Each package serves a different offering, split by who manages it.

`github.com/anthropics/anthropic-sdk-go/v2/vertex` is for Claude Models on Google Cloud (Google managed). Its entry points are `vertex.WithGoogleAuth(ctx, region, projectID)` and `vertex.WithCredentials(ctx, region, projectID, creds)`.

`github.com/anthropics/anthropic-sdk-go/v2/googlecloud` is for Claude Models on Google Cloud (Anthropic managed). You construct its client with `googlecloud.NewClient(ctx, cfg)`, and that client is in beta.

Find out which of the two offerings your project uses, then import the matching package.